**Self-test: true or false on Claude Managed Agents session configuration**

*A session created with the `agent_with_overrides` form loses its link to the stored agent.* False. The `agent` object in the response shows the configuration after overrides, yet its `id` and `version` are still those of the base agent.

*In a multiagent session, a `model` override changes every participating agent.* False. It affects the coordinator and the coordinator's `{type: "self"}` copies. Roster agents referenced by ID keep the configuration that they were created with.

*Once a session exists, its `inference_geo` pin cannot be moved.* True. The pin is part of the model configuration, which is fixed for the session's lifetime.

*Because `system` is fixed, a session can never receive new system-level guidance.* False. The configured field cannot be edited, but a `system.message` event sent between turns appends system-level context.

*Sending `sessions.update()` a `tools` array with one new tool adds it to the existing list.* False. The array becomes the entire list. To append, `GET` the session, add the tool to the array that comes back, and `POST` the full array while the session is `idle`.

*A session's title is locked at creation along with its model.* False. `title`, `metadata` and `budget` are separate from the agent-configuration fields, and they have session-update paths of their own.